Order matters when creating an internal organization for staff use of Claude under the Enterprise Frontier Safeguards (EFS) beta. Accept the EFS terms first and create the organization second. Done the other way around, an organization-wide retention setting on the customer-traffic organization isn't copied to the new one. The setting that depends on this sequence is Legacy zero data retention (Legacy ZDR).